Rosa looks after a tunnel for her team and has been tracking its certificates in a spreadsheet that nobody remembers to update. She wants the real list, straight from Anthropic.

The Claude API's List Tunnel Certificates endpoint gives her that list. A request to `GET /v1/tunnels/{tunnel_id}/certificates` returns the certificates registered on the tunnel named in the path. The endpoint belongs to the Tunnels API, which is in research preview and may change without a deprecation period, and every call needs the header `anthropic-beta: mcp-tunnels-2026-06-22`.

```bash
curl https://api.anthropic.com/v1/tunnels/$TUNNEL_ID/certificates \
    -H 'anthropic-version: 2026-10-21' \
    -H 'anthropic-beta: mcp-tunnels-2026-06-22' \
    -H "Authorization: Bearer $ANTHROPIC_API_KEY"
```

Archived certificates stay out of this default result, so Rosa adds `include_archived=true` when she wants those too.